A private equity associate is asked to size up a privately held business for which she has no annual filing. She has a few press releases and one funding announcement, and she wonders whether any historical baseline is possible.

Task 2 (Financial Modeling) of the initiating-coverage skill, in Anthropic's anthropics/financial-services repository, has a separate path for private companies. Claude first gathers the available data: financial statements if there are any, press releases with revenue figures, funding announcements, and industry estimates or comparable company data. It then creates a simplified historical file. That file contains estimated revenue if available, estimated margins (taken from comparables if needed), and key ratios and metrics. All assumptions and sources must be documented.

Her press releases can supply revenue figures, and similar companies can fill the margin gap, provided the file records where each estimate came from.